**What is the event filter called in my client?**

Returning only chosen event types from a Claude Managed Agents session's history is possible from several clients of the beta API, but each one writes the option its own way. A curl request adds square brackets and uses `types[]`. On the command line, the CLI drops the plural and takes `--type`. Go and C# capitalize the name as `Types`. Python code passes the lowercase `types` to `client.beta.sessions.events.list`, the method that lists a session's past events.